Anthropic's case study on Parcha uses transaction monitoring to show how compliance criteria vary between banks. One institution flags transactions over $10,000 to certain countries, while another monitors velocity patterns or merchant categories. Each such variation previously required custom code. Parcha's system, powered by the Claude Agent SDK, adapts to these requirements "through configuration, not reconstruction."